# Descriptive objects in the Zoom Video SDK for Windows

Some interfaces in the Zoom Video SDK for Windows mostly describe things rather than perform actions. The Zoom plugin's Windows API reference lists two groups of them: selectable items, and buffers of raw media.

The selectable items include hardware devices and virtual backgrounds. Cameras, microphones and speakers are represented by `IZoomVideoSDKCameraDevice`, `IZoomVideoSDKMicDevice` and `IZoomVideoSDKSpeakerDevice`, and all three expose an identical trio of methods. `getDeviceId()` and `getDeviceName()` return `const zchar_t*` strings, and `isSelectedDevice()` returns a `bool`. A virtual background, `IVirtualBackgroundItem`, follows a similar shape with different names. It offers `getImageFilePath()` and `getImageName()`, a `getType()` that returns `ZoomVideoSDKVirtualBackgroundDataType`, and `isSelected()`.

The media buffers hold video and audio. `YUVRawDataI420` is a video frame in YUV420 (I420) format, split into three `char*` planes: the luminance plane from `GetYBuffer()`, and the two chrominance planes from `GetUBuffer()` and `GetVBuffer()`. Its metadata covers dimensions (`GetStreamWidth()`, `GetStreamHeight()`), a rotation of 0, 90, 180 or 270 (`GetRotation()`) and a timestamp (`GetTimeStamp()`). It is reference counted through `CanAddRef()`, `AddRef()` and `Release()`.

`AudioRawData` is simpler, with a single buffer of PCM samples that are 16-bit signed. `GetBuffer()` returns that buffer, and `GetBufferLen()` measures it in bytes. The sample rate in Hz comes from `GetSampleRate()`. A `GetChannelNum()` value of 1 means mono and 2 means stereo.